Marta leads a four-person team building billing software, and she keeps finding the same drift. The written requirements say one thing, the tests check something slightly different, and the code does a third thing. She wants a way of working with Claude in which those three stay tied together.

SpecSheriff, a plugin listed in the Claude marketplace, is aimed at this problem. Its listing calls the approach spec-anchored development and describes the plugin as "the skills, the SpecSheriff guidelines and the SpecSheriff tools that hold a specification, its tests and its code to one another." Marta would therefore get three kinds of things: skills, a set of guidelines, and tools. Their shared purpose is to keep her specification, her tests and her code matched. The marketplace page for SpecSheriff carries an "Add to Claude" link for adding the plugin.